**Checking your install's ID and domain against claude.ai**

A mismatch between your install's settings and the values on the tunnel's page in claude.ai explains two Claude Enterprise MCP tunnel setup errors. When only the tunnel ID is in question, fix yours if it differs; that check belongs to the 404 `Tunnel not found`. When ID and domain both need comparing, and agreement on both means that setup saved a bad value that you must correct, the message is `Each tunnel has its own domain`.